Branching on the HTTP status of a failed call, or examining the headers that came with it, calls for access to the error response itself. The Anthropic Python SDK attaches both to the exception that it raises when the Claude API returns a 4xx or 5xx response. The status is in `status_code`, the raw `httpx2.Response` with its headers is in `response`, and the class that carries them is `APIStatusError`.